A ferry operator's schedule assistant was tuned for predictability: the randomness settings are turned down, and every request obliges the model to call a departures-lookup function. The team is moving it to Claude Sonnet 5.6 on the Messages API and wants to know which settings survive.

Neither group does. The sampling parameters `temperature`, `top_p` and `top_k` have to be left out of Claude Sonnet 5.6 requests altogether.

Tool choice, the setting that governs whether the model calls a tool, takes only `auto` or `none` on Claude Sonnet 5.6. The values `any` and `tool` are forced tool use, and an alternative to forced tool use has to take their place.

A request that breaks either rule can return a 400 error, so the team should delete the three sampling parameters and replace the forced tool choice before sending traffic to `claude-sonnet-5-6`.